**Q: What belongs in my handler for `schema_enforcement_failed`? I was going to parse what I could and patch up the rest.**

Skip the salvage step. In the Claude Messages API, `stop_reason: "schema_enforcement_failed"` occurs in the rare cases when Claude's output doesn't match your schema. The handling has two parts: discard the response, and don't run any of its tool calls.

If your agent loop executes every `tool_use` block that it finds in `content`, put the stop reason check ahead of that step. With the Anthropic Python SDK:

```python
if response.stop_reason == "schema_enforcement_failed":
    response = None  # discard it and run none of its tool calls
```